# Design Note: Preparing a Claude-Based Classifier for Production

This note describes how to measure and release a system that uses the Claude API to sort inputs into categories. Its recommendations come from evaluation answers in the Claude Cookbook guide "Retrieval augmented generation" (July 2, 2024).

## Evaluation metrics

Three numbers describe the classifier, and the team tracks all of them.

| Metric | Definition |
|---|---|
| Accuracy | Percentage of correct predictions |
| Cost | Average cost per classification |
| Speed | 95th percentile response time |

The 95th percentile response time is the duration within which 95 percent of requests finish, so it reflects slow requests as well as typical ones.

## Output length

Where a request should return a single token from Claude and nothing more, `max_tokens` is set to 1 in the request:

```json
"max_tokens": 1
```

That value limits the response to one token, so it fits only cases in which the whole expected output is one token long.

## Release requirements

A reliable deployment includes seven practices, and each one gets an owner before launch:

1. Retry logic for error handling.
2. Thorough staging and testing.
3. Load testing.
4. Error handling and logging.
5. A gradual rollout.
6. Documentation and training.
7. Monitoring and alerting.

In this design, accuracy, cost and speed are first recorded in staging. The same three figures are checked again during load testing and watched as the gradual rollout proceeds.